**Q: About to put schema-constrained streaming behind a load balancer. What timing surprises should I budget for?**

Plan for two with Claude API structured outputs. The first request with a new schema pays a one-time compilation cost, and later requests with the same schema use a 24-hour cache. Claude Opus 5.6 and Claude Sonnet 5.6 can compile the same JSON output schema again on a later request, so on those models the delay may return.

The second is the rhythm of the stream. Structured outputs arrive in larger pieces, and during a long pause the pings can be 30 seconds apart. Give the load balancer's idle timeout room beyond that gap so it doesn't close a stream that is still working.